**Which mode a new conversation starts in**

New conversations keep opening in Manual in any browser or app where Manual was your most recent choice. If you have never selected a mode, the plan's default applies: Enterprise uses Manual (the Cowork side panel in Chrome is the exception), while Auto is rolling out as the default for Pro, Max, Ultra, and Team. Both options live in the message box's permission setting in the new Claude experience, where chat and Claude Cowork are combined.